**Continuing a local Claude Code session from another device**

A member may want to pick up a Claude Code session running on their computer from the Claude mobile app or from claude.ai. Admins control this with "Remote Control", and the Compliance API's Get effective organization settings endpoint reports it as the boolean `claude_code_remote_control_enabled`. An organization can also demand verification of every new device before it connects remotely to Claude on a member's computer. That requirement is labeled "Require trusted devices" and appears in the API as `claude_code_trusted_devices_required`.